Parallel agents can report findings that are wrong, overlook others, or need an earlier phase finished first. Anthropic's orchestration mode example (Claude API, Python SDK, `claude-opus-5-6`) describes a technique for each case. Sending a second wave to test the first wave's claims against the material under review is adversarial verification. Assigning one agent to search for omissions is a completeness critic. Making separate calls for understanding, design, implementation and review, and reading each outcome before the next call, is multiphase sequencing. All three appear under "Quality patterns" in the description of the custom `Workflow` fan-out tool.